Two customers of the same Claude Platform company are both leaving zero data retention (ZDR). For each, the company stops sending requests with ZDR, which is the step that ends it. Only one of them has the eligibility mark taken off their user profile afterward. The other keeps the mark, because removal is reserved for end customers who don't get a second program through the company. That program is Enterprise Frontier Safeguards.